External sharing is an organization setting for Claude artifacts on Team and Enterprise plans. Once an Owner turns it on in Organization settings > Artifacts, users can share an artifact with anyone who has the link. The switch also governs links that already exist. Turning External sharing off stops existing public links from working until the setting is turned back on. Artifacts that an Owner has individually allowed for external sharing are the exception, and their links keep working.